**Windows admin here. We deploy Claude Code managed settings to `C:\ProgramData\ClaudeCode\managed-settings.json`. That's still the right place, correct?**

No, that location was deprecated. Claude Code 2.1.2, released January 9, 2026, deprecated the Windows managed settings path under `ProgramData` and told administrators to migrate to one under `Program Files`.

Deprecated path:

```
C:\ProgramData\ClaudeCode\managed-settings.json
```

Path to migrate to:

```
C:\Program Files\ClaudeCode\managed-settings.json
```

The `ClaudeCode` folder name and the `managed-settings.json` file name are identical in both, so the only part that differs is the parent directory. Update your deployment so that it places the file under `C:\Program Files`. This deprecation concerned the Windows path specifically.